Rafael's monitoring script pages the network team with "ownership record missing" whenever a check on the company's website name does not succeed. Twice the team found the record in place, so the alert is misreading something.

The script reads `claude_directory_domain_checked` activities from the Compliance API's GET `/v1/compliance/activities`. This Claude directory activity records a check of whether an organization controls a domain name it added. Its `result` has four values:

- `proven`: the DNS TXT record that proves control was found.
- `not_proven`: the domain's DNS gave a usable answer, and that record was not in it.
- `could_not_check`: the check got no usable answer from the domain's DNS.
- `unspecified`

Rafael should send the missing-record alert only for `not_proven`. A `could_not_check` result says nothing about who controls the domain name.